If the spinner, shimmer, or flash effects in Claude Code are distracting, they can be reduced or switched off. Claude Code plays these animations unless told otherwise. One route is the **Reduce motion** row in `/config`. The other is a settings file at user, project, local, or managed scope, where the matching Boolean key is `prefersReducedMotion`. Its value starts as `false`, and writing `{"prefersReducedMotion": true}` cuts the motion.